How many tokens of this request came out of the prompt cache? The Claude API answers that in the usage data of each response. A program written with the beta Rust SDK can log the count after every call, for example to see how much of a cached system prompt was read. The field to log is `message.usage.cache_read_input_tokens`.

```rust
use anthropic::types::messages::{CacheControl, TextBlockParam};

let system = TextBlockParam::new(long_system_prompt).cache_control(CacheControl::ephemeral());
let message = client.messages().create(params.system([system])).await?;
eprintln!("cache read tokens: {:?}", message.usage.cache_read_input_tokens);
```